# Worked example: a parked session in the openshell-policy quickstart

An operator runs Anthropic's openshell-policy quickstart (claude-quickstarts repository), where a Claude Managed Agents session's tools execute in an NVIDIA OpenShell sandbox. A poller hands work items to the script `on-work.sh`. The operator stops the dispatcher in the middle of a turn. The open points in the quickstart's ARCHITECTURE.md explain what follows.

**Why the session hangs.** `on-work.sh` stops the sandbox, and that kills the worker without its own shutdown. The session can stay parked on its tool call until the operator runs `agentpolicy resume --session`. The document notes that signalling `ant` inside the sandbox first would let it hand the work item back.

**What `resume` assumes.** It frees the work item by the session's id. That id matched the work id in testing, which the document calls "an observation, not a documented contract." The real id reaches `on-work.sh` from the poller as `ANTHROPIC_WORK_ID`; recording it with each dispatch and refusal would remove the assumption.

**Why the exit code settles nothing.** `resume` exits 0 whether or not it freed anything. The ledger, the quickstart's audit log, is no complete guide either, since refusals other than a stop are not written there.

**What is left behind.** Sandboxes are never deleted. The document suggests that the audit collector could follow only running sandboxes and let go of a stream once a stopped one has drained.

**A different delay.** If the worker were still alive and the work item were delivered a second time, the poller would block. `on-work.sh` keeps its per-session lock for as long as the worker lives, and the second delivery waits up to 300 seconds before giving up.